Law Student is a Claude plugin built around Socratic drilling, or practice by questioning. Anthropic says it "won't give you the answer, because the point is learning." The plugin covers case briefing, outlining, IRAC (issue, rule, application, conclusion) grading, and bar prep with jurisdiction distinctions. It is one of the plugins listed in Anthropic's Claude for the legal industry guide.